**Which sources carry identifiers and which carry none**

Four of the six sources under `sources.model` and `sources.instructions` carry identifiers in the `anthropic_beta_claude_tag_slack_workspace` resource, which the public beta Anthropic Terraform provider uses for a connected Slack workspace. Those four cover the channel, the parent channel, the grid channel and the workspace:

```text
slack_channel.slack_channel_id
slack_parent_channel.slack_channel_id
slack_grid_channel.slack
slack_workspace.slack_workspace_id
```

The remaining two have schemas with no nested attributes listed at all, and they are named `slack_default` and `default`.